**The `score` helper in the Managed Agents prompt versioning tutorial**

`score(version)` is a helper defined in the Claude Cookbook tutorial on Managed Agents prompt versioning (published April 7, 2026, written with the Anthropic Python SDK). It runs every ticket of a labelled test set through one pinned agent version and returns correct and total counts per team. Calling it for version 1 and again for the updated version gives two result sets, and any team whose correct count fell is flagged.

```python
v1_scores = score(version=1)
v2_scores = score(version=agent.version)
for team in sorted(v1_scores):
    c1, n1 = v1_scores[team]
    c2, n2 = v2_scores[team]
    flag = " <-- regressed" if c2 < c1 else ""
    print(team)
    print(f" v1: {c1}/{n1}")
    print(f" v2: {c2}/{n2}{flag}")
```